**Q: We'd like Claude Opus 5 to draft a quarterly budget workbook and a deck to go with it. Our company has a house style. Will it just know what we want?**

It can do the work, but you have to supply the style. Claude Opus 5 generates and works with complex spreadsheets that span multiple sheets and contain non-trivial formulas, and it produces well-structured slide decks.

Any specific styles or templates it needs to follow belong in the prompt. For your case, that could look like this:

```text
Use one sheet per department plus a summary sheet. For the deck, follow our template: a title slide, one slide per department, and a closing slide with totals.
```

Describe the house style for both deliverables in the request itself.